A legal operations manager with no programming background wants something to keep watch on a feed her team cares about and run on a regular timetable. She assumes this will need a developer and a compile process.

Anthropic's claude-for-legal repository has no build step, because everything in it is markdown and JSON. The scheduled agents, which run on a timetable instead of waiting for a command, are stored under `<plugin>/agents/`. Each one is a markdown file with a cron-style schedule, a compact notation for when a job should run. Teams can add their own agents there for the watchers they need. One existing example is registry-sync in the `legal-builder-hub` plugin, which periodically checks watched registries of community skills for updates.